**My plan was to bump the chart version on our old MCP tunnel. A teammate says the "This is a beta tunnel" banner rules that out. Who's right?**

Your teammate. In Claude Enterprise, that banner on the tunnel's page means the install uses Helm chart 2 or earlier, or the Docker Compose file from the research preview. A tunnel like that has to be replaced with a new one, and you keep the old one working until then.

The banner is what selects this path, so ignore the **Beta** badge when deciding. Before starting, complete the research preview checks: confirm your organization's access, have an Owner revoke the Tunnels API key if you installed with one, review the IP allowlist (it applies to connect tokens), and check for a Beta token.